Defense practitioners send demand letters less often, but they may issue a counter-demand, a demand for contribution or a demand in an unrelated matter, so their posture is confirmed before any drafting. Users who act on both sides are asked per draft, as tone and default signer can change. Plaintiff or claimant users match the default. The value comes from `## Side` in the practice profile, which the demand-draft skill of the claude-for-legal litigation-legal plugin reads.